**Q: What does a production-grade React component for an embedded Zoom meeting look like?**

The `zoom-meeting-sdk-web` skill in the partner-built Zoom plugin (anthropics/knowledge-work-plugins repository) gives a production-ready pattern for Component View, the embeddable option of the Zoom Meeting SDK for Web. It imports `ZoomMtgEmbedded` from `@zoom/meetingsdk/embedded`, creates the client once in a `useEffect` into `clientRef`, keeps the container in a `useRef<HTMLDivElement>`, and tracks `isJoining` and `error` with `useState`. A `useCallback` join function gets `signature` and `sdkKey` from a backend `/api/signature` endpoint with role 0, then awaits `init` and `join` inside try/catch/finally:

```tsx
try {
  const response = await fetch('/api/signature', {
    method: 'POST',
    headers: { 'Content-Type': 'application/json' },
    body: JSON.stringify({ meetingNumber, role: 0 }),
  });
  const { signature, sdkKey } = await response.json();

  await clientRef.current.init({
    zoomAppRoot: containerRef.current,
    language: 'en-US',
    patchJsMedia: true,
    leaveOnPageUnload: true,
  });

  await clientRef.current.join({
    signature,
    sdkKey,
    meetingNumber,
    password,
    userName,
  });
} catch (err) {
  setError(err instanceof Error ? err.message : 'Failed to join');
} finally {
  setIsJoining(false);
}
```